**How TAMKO brought its workforce along: steps from its AI rollout**

TAMKO Building Products employs people ranging from high school graduates running production crews to holders of advanced degrees. Chairman and CEO David Humphreys told Anthropic how the roofing company involved all of them.

1. **Set a simple usage target.** In January 2025, TAMKO's manufacturing VP told people to use AI ten times a day and get used to it.
2. **Let employees present their own results.** TAMKO's first virtual AI Summit, in July 2025, had 16 of its own people showing real use cases to more than 200 employees dialed in.
3. **Ask the same questions every time.** Each summit covers the business problem, how AI was applied and what the value was. Five had been held, and agents doing real work appeared for the first time at the most recent one.
4. **Connect AI to company data with existing permissions.** Through six enterprise Model Context Protocol (MCP) integrations, Claude reaches SAP, Salesforce, plant historians and 47,000 documents, limited to what each employee can already see.
5. **Address old research habits.** Humphreys called the way people were taught to look things up the hardest habit to change. He saw a larger shift in letting AI say what to do rather than assuming one already knows.
6. **Reward early leaders with more responsibility.** "I like to say the prize for winning the pie-eating contest is more pie," Humphreys said. He moved an assistant general manager who took part in the AI breakthrough at the Columbus, Kansas, plant out of that plant to become TAMKO's evangelist. That manager leads the AI Operations Task Force, which goes plant by plant.